A developer-tools lead supports a mobile team and a team that works in WSL on Windows. His wiki page says where coding sessions should run, and he wants settings in Claude Desktop on 3P (third-party) to replace it.

Five Capabilities keys apply. Three also work with Admin Console deployments:

- `disableDesktopLocalSessions`: Disable local Code sessions
- `iosSimulatorEnabled`: Allow the iOS Simulator
- `claudeCodeProcessWrapperEnabled`: Use Claude Code's corporate launcher

Two have no Admin Console badge:

- `disableWslSessions`: Block WSL sessions
- `codeModeWithSandboxEnabled`: Allow Code Mode where the sandbox is required

For those two he relies on the standard routes. Unless labeled otherwise, any key can be set in an MDM profile or the local configuration file, or returned from a bootstrap server.